A Messages call in Java that throws `AnthropicInvalidDataException` from `create()` or `createStreaming()`, even though `model` and `maxTokens` hold ordinary values, may have another parameter set with raw JSON. The Anthropic Java SDK accepts a `JsonValue` for many documented body parameters of the Claude API, as in `.stopSequences(JsonValue.from("STOP"))`, but not for the ones it reads itself before sending. Besides `model` and `maxTokens`, that group includes `thinking` whenever the value is non-null, and a `JsonValue` there triggers the exception in both methods.